# SuperMe: questions and answers

**Where is SuperMe found, and what is it for?**
SuperMe has a plugin listing in the Claude marketplace on claude.com. By the listing's account, it supplies perspectives from top operator profiles in product, growth and marketing. The listing opens with the tagline "Think it through with the people who've done the work."

**Which skills come with it?**
Under "What's included", the listing names six skills and describes when each should be used:

1. `ask-how-others-handle-this`
2. `choose-what-to-build`
3. `evaluate-metrics`
4. `fundraise`
5. `get-customers`
6. `hire-someone`

**Which skill applies when someone doubts a test result?**
That is `evaluate-metrics`. It is intended for moments when the user wants to know whether a number or a test result is good or real. The listed example closest to doubting a test is "is this A/B result real". Two further examples concern retention: "is 40% retention good for B2B" asks about an existing figure, and "what retention should we aim for" asks about a target. Casual phrasing like this is enough, according to the description.

**Which skill applies when someone is filling a role?**
The `hire-someone` skill is intended for a user who is hiring, again even when the question is casual. A user might ask "what do I look for in a first salesperson" or request "interview questions for a senior PM". The listing also gives "two finalists, can't decide" and "contractor or full-time" as phrases that fit this skill.